**`CLAUDE_CODE_DISABLE_REPLAYED_THINKING_PROBE`**

`CLAUDE_CODE_DISABLE_REPLAYED_THINKING_PROBE`, set to `1`, disables both retries that Claude Code can send after an unrecognized gateway `400` or `422` on a request carrying earlier thinking blocks. It requires Claude Code v2.1.334 or later.

```bash
export CLAUDE_CODE_DISABLE_REPLAYED_THINKING_PROBE=1
```

One use is an LLM gateway that rejects requests itself under a content policy. With the retries disabled, a conversation that the second retry (the one without the thinking blocks) would have recovered keeps failing until the developer starts a new session.